A procurement app releases purchase orders once its "ask the finance lead" custom tool shows a result reading "approved". The developer figures that only her server can answer that tool.

In Claude Managed Agents (beta, header `managed-agents-2026-04-01`) with async tools, the agent calls tools from scripts, and a script can send that result itself. In any environment, all the script needs is a call that can use a credential the API accepts for `user.custom_tool_result`, the event that carries a custom tool's result. In a self-hosted sandbox, any code that can use the worker's credential can do the same.

A custom tool's result is therefore no proof of approval. Her code that releases the order should check approval records filled from the finance lead directly, and release the order only when those records show consent.